A French-speaking consultant advising a client on Italian rules worries about two things: getting an answer she can read easily, and relying on an act that no longer applies. She also needs the wording itself, not only a paraphrase.

Each answer from Aptus.AI - NextOS, the legal research plugin in the Claude marketplace, arrives as a report in the user's language, which can be Italian, English or French. The report sets out four things: what each source provides, short verbatim quotations, the in-force status of the act, and a link to the full text on the Aptus.AI platform. She can read it in French, see from the status whether the act is in force, use the quotations for exact wording, and follow the link when she wants the complete document.